**Q: We got `organization_on_hold` from the Claude API this morning. I assume that's an unpaid invoice, so should I send it to finance?**

Billing isn't what this code signals. The Messages API (`POST /v1/messages`) returns `organization_on_hold`, with HTTP status 400, when Anthropic has disabled the organization for trust and safety reasons. An organization that is disabled for any other reason, billing included, does not get this code.

Check the error for an `appeal_url` field. When it is present, that URL is where the organization can appeal. The field is not always included, so any code that surfaces the link to an administrator should handle its absence.